A genealogy site has an agent that cross-checks family trees against scanned parish records. One turn halts with an error, and the developer assumes that the record lookups halted with it. An hour later the session still shows work in progress.

This is expected in Claude Managed Agents (beta, header `managed-agents-2026-04-01`) when a session uses async tools, where the agent starts scripts that make its tool calls. A stop halts the agent's turn, but after most stops the open scripts stay open. They have no time limit, the thread keeps the status `running` while they work, and runtime goes on accruing.

When the lookups are no longer wanted, the developer interrupts the agent, which ends the scripts. Sending a message is not a substitute, because after most stops a message leaves scripts open. The budget stop differs in that the server ends some scripts itself.